To reach the company's own tools, Cox Communications' marketing, sales and order-fulfillment agents use the Model Context Protocol, abbreviated MCP, and every one of them draws on the same knowledge base. These agents, among them the marketing agent CAMI and the sales agent SAMI, make up the suite Cox calls "ami," as described in an Anthropic customer case study dated June 29, 2026.